Game masters run hours-long tabletop campaigns through an app built on `claude-opus-5-6`, with the world's lore held in a cached prompt. Tavern banter needs little thought. Then a siege begins, and each reply must track armies, supplies and earlier promises. The developer has considered starting a second conversation just for battles.

Claude Platform has a feature for this moment. The app uses adaptive thinking, in which Claude determines for each request whether to think and for how long, and effort is the main control over how often and how deeply that happens. When the right depth changes partway through a cached conversation, per-message effort is the feature to use. The siege turns call for more depth than the banter did, so the developer applies per-message effort at that point. As with any effort level, a thinking block is not guaranteed.